A healthcare startup founder is happy to talk but never knows which topic to raise this week. She wants suggestions that fit both current news and her own expertise.

Pressmaster, a startup on the Claude Platform, has a feature for this that CEO Raoul Plickat calls the "ideation ecosystem." It is a background layer driven by Claude that combines three signals: audience intelligence, real-time trends and the knowledge each user has accumulated on the platform. Each time a user interacts with Pressmaster, an agent is triggered. The agent reasons across those signals and surfaces content ideas that follow the direction that particular person would naturally take the conversation, so the suggestions draw on her own knowledge as well as on what is trending.